Every time Amara opens a new Claude Code conversation on her inventory app, she types the same reminders: leave the database structure alone, stick to the framework that the project already uses, and follow the team's coding style. Some days she forgets to paste them.

These reminders belong in CLAUDE.md, the instructions file that Claude Code loads into every conversation. It is the place for always-on instructions: project-wide standards that always apply, constraints, and framework preferences and coding style. Her database rule can be written there as a plain constraint:

```
never modify the database schema
```

A skill would be the wrong home for that line. Skills load on demand, when Claude matches a request to one, while Amara's rules need to hold whatever she is asking about. Once they are in CLAUDE.md, she can stop retyping them.